A library's catalog assistant has an instant ISBN lookup and a slow collection audit that uses async tools on the Claude Messages API. A malformed ISBN raises an exception, the loop dies, and resending the saved chat returns `unexpected tool_use_id`.

An error that ends the loop loses Claude's response along with any late results (outcomes of background calls) that were about to go out. The calls behind those results stay `running`, and a resend can then produce that error. When a quick tool fails, or a slow tool can't start, the loop should continue and answer the call with a failed `tool_result`. In Python:

```python
{
    "type": "tool_result",
    "tool_use_id": call.id,
    "content": "ISBN 12-X: lookup failed",
    "status": "failed",
}
```

Here `call` is the `tool_use` block being answered.